A photographer who dabbles in automation says, "I want Claude to help with my images," and cannot say much more. That request is too loose to build on.

The plugin-dev plugin's skill-development skill, which guides the creation of skills (packages of instructions and resources that extend Claude) for Claude Code plugins, handles this in Step 1 of its process. The aim is to understand concrete examples of how the skill will be used. These can come straight from the photographer, or they can be generated and then validated with her feedback.

The step finishes once there is a clear sense of which functionality the skill should support. Skipping it is allowed only when usage patterns are already clearly understood. It also stays valuable when the skill already exists, so it would be worth doing even if she were revising an older one.